Packing list in hand, a developer prepares the laptop from which she'll update a theater's box-office agent. She has the new server package and wants to know what else must be installed before the evening's downtime starts.

For self-hosted Claude Managed Agents, the machine that runs the upgrade needs these items:

- The new release's archive, a `.tar.gz` file.
- The `age` encryption tool, version 1.4.0 or later, because the backup commands use it.
- `pg_dump`, only when the deployment is on Kubernetes.

The theater runs on Docker Compose, so the archive and `age` are enough for her. A colleague who manages a Kubernetes deployment would add `pg_dump`, matched to the database server's major version (16 or later), since a restore can fail otherwise.